**Does on-demand tool loading trigger grammar recompilation?**

For Claude 5.5 and earlier models, the answer is no. The Claude API builds its strict mode grammar for those models from the complete tool list, and a request that uses tool search (supported from Claude 4.5 onward) always sends deferred definitions in the `tools` array with the rest. Holding some tools out of context therefore causes no recompile. The setting in question is `defer_loading`, which delays a tool's entry into the context window until a search finds it.